Adding a product to a creator's selfie can involve three reference images: the avatar, the product from the side and the product from the top. Extra references do not justify switching to a compose-style prompt, one that asks `nano-banana-2` to render a fresh picture. Claude is told to open with `Edit @Image1:` anyway, while `@Image2` and `@Image3` go on anchoring the product's pixels as they did before; nothing differs except the opening verb. This guidance for UGC (user-generated content) prompts comes from the QuickDesign skill's file `avatar-edit-not-regenerate.md`, published in the GitHub repository anthropics/claude-plugins-community.